`#include <cstdint>` is the fix that the Windows build-errors guide in the Zoom plugin for Claude gives for the undefined `uint32_t` error in the Zoom Windows SDK. The line goes right after `<windows.h>` and must come before any SDK header:

```cpp
// YourListener.h
#pragma once
#include <windows.h>
#include <cstdint>  // CRITICAL: Must come before SDK headers!
#include <auth_service_interface.h>
```

The guide requires it in all `.h` files that include SDK headers, and also in `main.cpp` or any other `.cpp` file that includes SDK headers directly.